**Can others see what I type into a Claude artifact?**

Information you enter into a Claude artifact may be visible to everyone who opens it, because some artifacts save entries where all their users can read them, as a shared tracker does with its items. Before typing anything sensitive, find out whether the artifact uses shared storage, the name for this kind of saved information.